**My understanding is that in RLHF, the method used to train Claude, people hand-write the perfect reply and the model copies it. Is that right?**

That isn't how the feedback works. In reinforcement learning from human feedback (RLHF), the human contribution is a ranking. A person is shown a set of example texts, at least two of them, and orders them by preference. The reinforcement learning process then pushes the model toward outputs that resemble the examples placed higher in that order. So the signal is comparative: it says which of the candidate texts people liked more. Anthropic applied RLHF to Claude to make it more helpful as an assistant.